# Worked example: writing plugin.json for a Claude Cowork plugin

This example follows the conventions of Anthropic's create-cowork-plugin skill for the plugin manifest, the file `plugin.json` that every plugin must have.

**Step 1: place the file.** The manifest goes at `.claude-plugin/plugin.json`. Component directories such as `skills/` and `agents/` do not go beside it; they stay at the plugin root, and only the ones the plugin uses are created.

**Step 2: fill in the template.**

```json
{
  "name": "plugin-name",
  "version": "0.1.0",
  "description": "Brief explanation of plugin purpose",
  "author": {
    "name": "Author Name"
  }
}
```

Only `name` is the minimal required field. It must be kebab-case: lowercase with hyphens, with no spaces or special characters. A name like `plugin-name` passes, while `Plugin Name` does not. The plugin's directory and file names use kebab-case as well. The `version` uses semver format (MAJOR.MINOR.PATCH) and starts at `0.1.0`. The fields `homepage`, `repository`, `license` and `keywords` are optional.

**Step 3: add custom component paths if needed.** The manifest can point to components through four keys:

```json
{
  "commands": "./custom-commands",
  "agents": ["./agents", "./specialized-agents"],
  "hooks": "./config/hooks.json",
  "mcpServers": "./.mcp.json"
}
```

Here `agents` takes an array, so subagents can come from two directories. These custom paths supplement auto-discovery and do not replace it, which means that components in the standard locations are still discovered after the keys are added.